**New to the Python SDK: how do I print Claude's reasoning separately from its answer?**

Request summarized thinking from the Claude Messages API, then sort the response by block type. Thinking is Claude's work before the answer, and `"display": "summarized"` returns a readable summary of it. This Python example uses Claude Opus 5.6:

```python
client = anthropic.Anthropic()

response = client.messages.create(
    model="claude-opus-5-6",
    max_tokens=16000,
    thinking={"type": "adaptive", "display": "summarized"},
    messages=[{"role": "user", "content": "Should a 25% discount or a $15 coupon come first on a $120 jacket?"}],
)

for block in response.content:
    match block.type:
        case "thinking":
            print(f"Thinking: {block.thinking}\n")
        case "text":
            print(f"Answer: {block.text}")
```

The two block types keep their content in different attributes: `block.thinking` holds the summary, and `block.text` holds the answer. Check `block.type` on every item of `response.content`, since the first block isn't always the answer.